An NDA review prompt for Claude works well in three parts. First, ask for a recommendation at the top: sign as is, sign with changes, or escalate. Second, for each playbook position, ask for the clause quoted with its section number, whether the draft meets the position, and a high, medium, or low risk rating, plus fallback wording and one plain-English line where it deviates. Third, ask for "no clause found" and the sections read where nothing applies, a list of what needs a lawyer's decision, and sources and assumptions at the end.